**Q: I'm new to regulatory work and was asked to keep an eye on proposed rules that are open for comment. Can Claude for Legal help me stay organized?**

Use the NPRM Comment Tracker, where NPRM stands for notice of proposed rulemaking. It belongs to the `regulatory-legal` plugin in Anthropic's Claude for Legal repository and does three things: it reviews open NPRM comment periods, logs decisions, and tracks deadlines. Run it with:

```
/regulatory-legal:comments
```

The command name is simply `comments`, with no "nprm" in it. Outputs from Claude for Legal plugins are drafts for attorney review, so a lawyer still reviews and verifies what the tracker reports before anyone relies on it.